Several employees have asked Ingrid, an IT administrator, why they must still choose between two modes in Claude when friends at other companies work in one conversation. Her organization uses zero data retention (ZDR), and she wants to know whether she can give staff the same thing.

The feature they describe is the unified Claude experience, in which chat and Claude Cowork share a single conversation. Team and Enterprise plans get it where **Chat and Cowork unified** is turned on, but organizations that use ZDR can't have it enabled.

The February 1, 2027 date, when the unified experience turns on by default for organizations with customer-managed encryption keys (CMEK), doesn't apply to organizations that also use ZDR. Ingrid's colleagues keep using **Chat** and **Cowork** as separate options, the setup called Cowork (Legacy).